**"The program file this Remote Control started from is gone"**

This warning appears in the terminal running `claude remote-control`, Claude Code's server for reaching local sessions from web or mobile. The program file the server launched from is missing, and new sessions run the newer version that replaced it. To bring the server onto that version as well, stop it and run `claude remote-control` again. New sessions start without a restart, with one exception: if Claude Code is installed on network storage, restart the server now and follow the Install on network storage instructions.